**`/compact` versus `/clear` in Claude Code**

The `/compact` command summarizes a Claude Code conversation, and to do so it must read that conversation. Compacting a large context is therefore a large request in its own right. The `/clear` command starts fresh and costs nothing. Choose `/compact` when you need continuity with earlier work and `/clear` when a clean start is what you want.

```text
/compact
/clear
```